**Removing access doesn't take back a duplicated artifact**

Once a coworker from another of your company's organizations has duplicated your Claude artifact into their own organization, the copy stays there after you remove them. Duplicating is possible for most artifacts at any access level, Viewer included. Each such coworker also takes one of the 50 places allowed per artifact, because Claude treats them as invited from outside your organization. This applies to colleagues invited across organizations under one parent organization, a beta feature on Enterprise plans.